**Which way of testing a Claude prompt gives the most confidence, and what's the catch?**

Of the usual options after drafting a prompt, the one that gives the most confidence is to run it through an evaluation pipeline that scores it, then iterate on the prompt based on objective metrics. The alternatives are informal: testing once and calling it done, or testing a few times and tweaking for a corner case or two.

The catch is that the pipeline requires more work and more cost than either informal option. In exchange, you get much more confidence in the prompt's reliability, because your revisions are guided by measured scores across a broader range of test cases.